**Cross-referencing for critical work**

Cross-referencing with trusted sources is what Anthropic advises when an answer from Claude or another AI feeds into critical work. Users should be skeptical and should double-check specific numbers, dates and citations. If something sounds off, they should ask follow-up questions. These habits guard against hallucinations, the errors in which an AI makes something up and often presents it confidently.